**A second namespace needs Claude API access. I'm fine writing another federation rule, but can it point at the `svac_...` account I already made?**

Give it its own. With Workload Identity Federation (WIF) on Kubernetes, create a distinct federation rule and a distinct Anthropic service account for each namespace. The service account is the `svac_...` identity that a rule's `target` maps tokens to, separate from the Kubernetes service account named in the token's `sub` claim.

You're right to leave the existing rule alone rather than widen it. Each rule's `match` block should be locked to the narrowest scope that fits its use case. For the new one, that means the full `system:serviceaccount:<namespace>:<name>` subject with no trailing `*`, plus a required `audience`.